Dropping the refused reasoning would have been the easy way out for a car-maintenance chat. It splits each conversation between two Claude models, one prompted for diagnosis and one equipped with booking tools, but its requests do not use `adaptive` thinking.

That rules out `"drop_block"`, the `prefix_mismatch_behavior` value normally sent in this case, because it needs `adaptive` thinking. The underlying problem comes from preserved thinking on the Claude API. Where each model has its own `system` or `tools`, the setup fails whenever one model runs the prefix check, the test that the earlier conversation is unchanged, on `thinking` blocks produced by the other.

The remedy has two parts. Move both models to one shared `system` and one shared `tools` list, and delete all earlier thinking a single time. Recording that deletion keeps the removed blocks from returning on the next turn.